# Decision guide: picking a sandbox runtime for MCP code mode

A Model Context Protocol (MCP) host that offers programmatic tool calling (code mode) needs a sandbox, an isolated runtime for the tool-calling scripts that the model writes. Three questions narrow the choice:

1. Which language should the model write?
2. Which language is the host application written in?
3. How much isolation is needed?

The runtimes below are examples, not endorsements. Evaluate the maturity of each one against your own use case.

| The model should write | Example runtime | Host language | Approach |
| - | - | - | - |
| JavaScript | Deno, `isolated-vm` | Rust, Node or CLI | V8-based, with fine-grained permissions |
| Python | Monty (experimental) | Rust | Minimal interpreter built for AI use cases |
| TypeScript | pctx (early-stage) | Python or Rust | Code mode concepts as a library |
| Any language, via Wasm | Wasmtime | Rust, C or Go | Capability-based security |

**If you want full lockdown for JavaScript,** Deno and `isolated-vm` let you disable all permissions.

**If the scripts should be Python and the host is Rust,** Monty is a candidate, and it has no I/O by default. Its experimental status belongs in the evaluation.

**If the host is Python and the scripts should be TypeScript,** look at pctx, which also has low-level Rust support. It is still early-stage.

**If the host is C or Go, or the script language is none of the above,** consider Wasmtime. The code is compiled to Wasm, whatever its original language, and then run under capability-based security.